A logistics company plans delivery schedules with Claude Sonnet 5.6. Assuming that the highest setting gives the best plans, an engineer turned it all the way up. Token usage climbed, and a few runs came back with no schedule at all.

The setting is effort, sent as `output_config.effort`, and Claude Sonnet 5.6 offers five levels. Both symptoms match the risks of `max`. At that level the model can use many more tokens without producing a better result. It can also reach the `max_tokens` limit (`maxTokens` in Java and PHP, `MaxTokens` in C# and Go) and return no text.

Try `max` last. Begin at `medium`, the default on Claude Sonnet 5.6, or at `low` if the code previously ran without thinking. Compare quality and cost across levels on the company's own scheduling jobs before moving to `max`.